**Checking whether a Windows PC can skip the Claude Science virtual machine**

Before Claude Science code can leave its virtual machine and run straight on Windows, check three things. The operating system must be Windows 11 24H2 or newer with the November 2026 update installed. The Claude desktop app must be at 19.28495 or newer, or on an Arm PC, the Arm build at 19.39161 or newer, where Windows 11 26H1 isn't yet supported. On a Team or Enterprise plan, an Owner has to permit it. The switch these conditions unlock is **Run directly on this PC**, which gives files less protection than the virtual machine does.